**Q: I'm adding code next to the existing tool and structured-output helpers in Anthropic's Ruby SDK. Which internal routes am I expected to reuse instead of writing my own?**

In anthropic-sdk-ruby, new sibling code follows the existing shape, and the CLAUDE.md guide names four routes. Reads of a value that may be either a hash or a model go through `Runner#read_field`. Tool serialization and API names go through `Helpers::Messages.distill_input_schema_models!` and `tool_api_name`. Structured-output parsing happens in the `unwrap` step, `parse_input_schemas!`, and any new response path has to thread through it. Optional gems are loaded with a lazy `require`, following the pattern in the Vertex client.